**Q: The command said my server works without a sign-in. Sounds like good news, so I'm done, right?**

Read the rest of the message. If `claude mcp add --web` printed `works without a sign-in, but claude.ai hasn't marked it as connected`, Claude Code won't load that connector's tools, and the command stops there. To get the tools, add the MCP server to your Claude Code configuration with `claude mcp add --transport http`.

It's easy to confuse this with `needs no sign-in from you`, which is a normal ending. After that message no browser opens, and you load the tools by running `/reload-plugins` in an open session or starting a new session, then confirm with `/mcp` that the connector is listed.